**Q: Every single Claude Tag API call I make comes back 404, even plain list calls. Have the endpoints been removed?**

Check your headers before anything else. The Claude Tag API is in beta (for Claude Enterprise organizations), and a request that lacks its beta header gets a `404`, as though the endpoint didn't exist. That applies to every request, which matches what you're seeing. The header is:

```
anthropic-beta: experimental-claude-tag-2026-10-21
```

The SDK and the `ant` CLI send it automatically, so this is mainly something to verify in cURL requests, where you supply the headers yourself.